**Coming from config systems that deep-merge: does `tools` in a Claude Managed Agents session override get appended to what the agent already has?**

Nothing is appended. In Claude Managed Agents (beta), a value inside an `agent_with_overrides` object takes the place of the agent's value completely, and overrides are never merged with the agent's configuration. Suppose the agent defines three tools and you want a fourth for one session. The `tools` override must contain all four, because a list holding only the new tool produces a session with just that tool.

If the session needs no change to its tools, leave `tools` out and it inherits the list from the referenced agent version. You can confirm the result in the create response, whose `agent` object shows the configuration after overrides.